Replacing an MCP tunnel marked "This is a beta tunnel" in Claude Enterprise takes seven steps in a fixed order:

1. Set up a new tunnel.
2. Add the new connectors.
3. Move members to the new connectors.
4. Remove the old connectors.
5. Stop the old install.
6. Archive the old tunnel.
7. Delete the old credentials.